**Q: I've just been handed our Claude Enterprise organization, and I prefer scripts to settings screens. What's the full range I can reach from code?**

Four administrative APIs apply to a Claude Enterprise organization, the kind used for Claude apps such as claude.ai:

| Task | API |
| --- | --- |
| Manage members and groups | Admin API (documented as User management) |
| Report how people use Claude | Analytics APIs |
| Report token usage and cost | Usage and Cost Analytics API |
| Read activity records, chats and files | Compliance API |

Start by getting a credential. An Enterprise Admin API key manages the organization through the APIs its scopes cover, so the scopes decide which rows of this table a given key can reach. The Compliance API also has to be turned on, which happens once for the parent organization and applies to every linked organization.